A volunteer at an animal shelter built an adoption app and now wants it to keep records of the animals. She can't remember whether the data storage was ever switched on, and she would like to check first and turn it on if it wasn't.

Since she built the app in Lovable, the Lovable MCP Server is the connector to look at. It appears in the Claude marketplace under the name Lovable, with an "Add to Claude" option, and it has two database tools:

```
get_database_status
enable_database
```

`get_database_status` is named for her first question, the status of the database. `enable_database` is named for the follow-up, enabling the database. These two are the only tools with "database" in the name among the 24 that the server offers for creating, iterating on, inspecting and deploying Lovable projects.